Skiers asking a resort's trail-conditions chat which lifts are open wait longer than they like, and the operations director has signed off on $250 and one week to test faster Claude API setups. The developer reads that as permission to adopt any setup the tests can afford.

A measured latency search on the Claude API, which weighs many speed changes against each other on an eval, keeps two sums apart. The budget for measuring is set in dollars and time and pays for the experiments. The cost limit per task caps what one skier's question may cost under the chosen setup. Approving the $250 settles only the first sum. The developer still needs the director's answer on the second, either a named limit or a statement that speed is wanted at any price. Both decisions go with the plan unless an earlier answer has already settled them.